`[Image #N]` is the chip that Claude Code inserts at the cursor when an image is pasted, a behavior introduced in version 2.1.83. The chip lets the user reference the image positionally within the prompt. That release of Anthropic's terminal coding tool also let Claude reference the on-disk path of clipboard-pasted images for file operations.